Students using an astronomy homework helper pick a level, beginner or advanced, and the developer wants each level to get different instructions, a different model and a different skill set. His first design starts the conversation, then asks for the level and patches the settings.

That order doesn't work in Claude Managed Agents (beta). After a session is created, only the agent's `tools` and `mcp_servers` can change. The `model`, `system` and `skills` values are not updatable on an existing session.

The fit is agent configuration overrides, which are values supplied when the session is created so that it runs with something other than the agent's saved settings. The app asks for the level first and passes the matching `model`, `system` or `skills` override at creation. For extra guidance later, a `system.message` event can append system-level text, on models that support it.